A download in place of rendered content has two possible causes in an eval report built by the claude-api skill's full viewer, `build-report.mjs`. One is size: only attachment paths below roughly 2 MB get inlined into `report.html`, so a bigger artifact remains a download link. The other is type: a slide deck in pptx or a document in docx from a Claude app's eval falls outside the types the viewer displays and appears as a download chip. Attachments of that sort use the kind `file`.